An events producer named Tomás is planning an online gathering for a sportswear label. He wants attendees to meet inside a designed 3D space that looks like the brand, and he does not want a plain grid of faces.

His idea matches "interactive virtual events", the first of five Unity scenarios in the video-sdk skill of the partner-built Zoom plugin, which is kept in Anthropic's knowledge-work-plugins repository on GitHub. The plugin describes these events as sessions based on Unity scenes and carrying branded interaction elements. It names two further ingredients: participant controls at runtime, meaning while the event is running, and custom overlays.

When Tomás briefs his developer on building with the Zoom Video SDK and Unity, the brief therefore has four items: the Unity scene that holds the session, the branded interaction elements, the runtime participant controls and the custom overlays.